`BetaToolRunner`, the beta helper in the Claude API Go SDK that automates the tool use loop, handles two edge cases without extra code. When a response stops with `pause_turn`, which happens when a server-side tool hits its iteration limit, the runner resumes the turn by itself. When `max_tokens` cuts off a tool call, the runner does not run that call.